A bare `*` does not open every site to Claude when it is placed on the built-in browser's allowed list in Claude Desktop on 3P (third-party deployments). The app ignores it, and it likewise ignores `$packageManagers` and any public-suffix wildcard like `*.co.uk`. Listing `example.com` brings `www.example.com` with it, while a host such as `docs.example.com` is not covered. Apart from these exceptions, the values of `builtinBrowserAllowedDomains` follow the same format as plain `allowedEgressHosts` entries.